The Canva connector links Claude.ai to Canva so that Claude can generate complete slide decks. Once it is connected, a deck that Claude produces, such as one built from a research paper, can be opened and edited directly in Canva. There the user adjusts the design, emphasizes key points and adds their own visual style to what Claude created.